# Worked example: connecting a Google Cloud identity in Claude Tag

An admin wants Claude to query BigQuery from a Slack channel through Claude Tag's federated agent access. The project number is `123456789012`, the pool is `claude-pool`, and the provider is `claude-provider`.

**Provider.** The admin enters the full resource name in **Workload identity provider**:

```
//iam.googleapis.com/projects/123456789012/locations/global/workloadIdentityPools/claude-pool/providers/claude-provider
```

The project segment is numeric, and the pool is a workload identity pool. A workforce identity pool wouldn't be supported.

**Service account.** The project's default compute service account isn't accepted in **Service account to act as**, and neither is an App Engine one. The admin uses `reports@example-project.iam.gserviceaccount.com`. Leaving this optional field empty would also work, with Claude calling as the federated identity itself.

**Scope.** There is nothing to choose. The OAuth scope is fixed at `https://www.googleapis.com/auth/cloud-platform`, so the admin controls access to Google Cloud APIs through IAM. An API needing its own scope would answer 403 regardless of IAM.

**Hosts.** The bundle, the group of connections attached to the channel, already has a Google Cloud connection allowing `*.googleapis.com`. That wildcard covers every subdomain (though not bare `googleapis.com`), so it includes `bigquery.googleapis.com`. Two Google Cloud connections in one bundle can't cover the same host under **Allowed hosts**, even with different providers or service accounts. The admin puts the new connection in another bundle.

**Credential block.** **Block requests that mint new credentials** is on by default, and the admin leaves it on. Agent Proxy then refuses requests to Google's credential-minting and credential-delivering endpoints, gRPC included, before they reach Google. Because the block is best effort, the service account still gets least-privilege IAM.